# How to refresh the integrations table in legal-builder-hub

The `cold-start-interview` skill of legal-builder-hub, a plugin in Anthropic's anthropics/claude-for-legal repository, serves three occasions: a fresh install, a request such as "get me started" or "what should I install", and a re-check of integrations after an MCP connector has been added or removed. Its argument hint is `[--redo] [--check-integrations]`. These steps cover the third occasion.

**1. Add or remove the MCP connector.**

**2. Run the interview with the flag.**

```
/legal-builder-hub:cold-start-interview --check-integrations
```

Only the integration-availability check from Part 0, the interview's opening role-and-integration stage, runs again. Claude is told to update the `## Available integrations` table in `~/.claude/plugins/config/claude-for-legal/legal-builder-hub/CLAUDE.md` and to leave your role and practice profile as they are.

**3. Read the marks.** A ✓ is allowed only when an MCP tool call actually succeeded. A ⚪ marks a connector that is configured but untested, and it comes with a one-line how-to for confirming it. The skill forbids a ✓ based on `.mcp.json` declarations alone, on the grounds that it "misleads users into thinking something is wired up when it isn't."

**4. Keep `--redo` for a different job.** When the configuration file is fully populated, meaning it has no `[PLACEHOLDER]` markers and no `<!-- SETUP PAUSED AT: -->` comment, the skill treats the plugin as already configured and skips the interview unless `--redo` is given. A missing file starts the interview, and a file with placeholders or a pause comment leads to an offer to resume.